Claude Code, Anthropic's agentic terminal coding tool, is credited with three abilities in the article "Optimize code performance quickly" (October 6, 2025). Anthropic claims that it autonomously analyzes an entire codebase, that it correlates recent changes with performance degradation, and that it provides specific optimization recommendations targeting root causes rather than symptoms. The article raises these points for performance challenges that span multiple files or require architectural changes.